**How can I tell whether my Claude request actually ran fast?**

Check the `speed` field inside the response's `usage` object. The Claude Messages API fills it with `"fast"` or `"standard"`, depending on the speed at which the request ran. Fast mode is the opt-in setting, `speed="fast"`, that delivers up to 2.5x higher output tokens per second. With the Python SDK and Claude Opus 5.5, the check looks like this:

```python
client = anthropic.Anthropic()

response = client.messages.create(
    model="claude-opus-5-5",
    max_tokens=1024,
    speed="fast",
    messages=[{"role": "user", "content": "Hello"}],
)

print(response.usage.speed)  # "fast" or "standard"
```

In the raw JSON, `speed` sits next to `input_tokens` and `output_tokens` under `usage`.